**`human_review_on_with_external_storage`**

`human_review_on_with_external_storage` is an error code that the Claude platform's beta Workspaces API returns with HTTP status 400. It occurs when a request would leave a Workspace with `inference_data_privacy.safeguards_storage` set to External Storage and `inference_data_privacy.human_review` enabled. The reason is that Anthropic doesn't offer human review of data in a customer's own storage.

```
error_code: "human_review_on_with_external_storage"
```